**How to Get a Locally Hosted Zoom App to Load**

These steps follow the `zoom-apps-sdk` skill from the Zoom partner-built plugin in anthropics/knowledge-work-plugins. The skill is written against @zoom/appssdk v0.16.x and names 0.16.26+ as the latest release. A Zoom App is a web app displayed in Zoom's embedded browser, and ngrok is the tool the skill uses for local development.

**1. Fill in the domain allowlist.** In the Zoom Marketplace, add your own domain, `appssdk.zoom.us`, and every CDN domain the app uses. When a domain is not allowlisted, the app appears as a blank panel and reports no error.

**2. Update Marketplace after each ngrok restart.** Free ngrok URLs change on restart. Four places need the new value: Home URL, Redirect URL, OAuth Allow List and Domain Allow List.

**3. Avoid redeclaring the SDK global.** The CDN script for the Zoom Apps SDK defines `window.zoomSdk` as a global. Writing `let zoomSdk = ...` therefore triggers a redeclaration SyntaxError in Zoom's browser, a problem the skill calls the #1 gotcha. Either import the SDK from the NPM package `@zoom/appssdk` or assign the global to a different name:

```javascript
let sdk = window.zoomSdk
```

**4. Set the cookie attributes.** Zoom's embedded browser requires `SameSite=None` together with `Secure=true`. Sessions fail silently without them.